`initSdk` is the first call in the Flutter Video SDK lifecycle recommended by the Zoom plugin, a partner-built Claude plugin in Anthropic's knowledge-work-plugins GitHub repository. It initializes the Zoom Video SDK and takes an `InitConfig`:

```text
initSdk(initConfig)
```

In the plugin's recommended flow this call comes ahead of everything else. The Flutter app registers its event listeners afterward and joins a session later still.